A healthcare claims processing team can tell Claude that "claims" are insurance claims and not legal ones. Another team can specify that "our product" means Acme Cloud, ask for active voice and formal English, or prefer responses under 300 words. An owner might also route HR policy questions to an HR address in place of specific advice, or keep customer names, account numbers, and other personally identifiable information out of responses and generated artifacts. Each is an example use of organization instructions, which Owners and Primary Owners set on Team and Enterprise plans.